**Q: Getting `APIConnectionError` all over the resource tests in anthropic-sdk-ruby. Why?**

The mock API server isn't running. In Anthropic's Ruby SDK, the generated `ResourceTest` suites under `test/anthropic/resources/**` are the only tests that need it, and they reach it on port 4010 or at `TEST_API_BASE_URL`. `./scripts/test` starts the mock before running the suite. Everything else runs offline against WebMock, according to the repository's CLAUDE.md: the helper, credentials, middleware and client tests, plus two hand-written files that sit inside the resources directory, `resources/messages/streaming_test.rb` and `resources/beta/messages/streaming_test.rb`.